**Signature errors on every Claude API token exchange since our cluster's signing key changed. If we restart the pods or wait a day, does it clear up?**

Not if your federation issuer uses `inline` JWKS keys. In that mode of Workload Identity Federation, Anthropic validates Kubernetes tokens against the keys you registered. After the cluster rotates its service account signing key, those keys are outdated, and exchanges keep failing until you push the new JWKS (the cluster's key set). Refetch it from inside the cluster:

```bash
kubectl get --raw /openid/v1/jwks
```

Update the issuer with the contents of the returned `keys` array, leaving off the `{"keys": [...]}` wrapper. Rotation is rare and typically happens only during cluster upgrades, but keeping inline keys current is your responsibility each time it does.